The Batch API, where an organization can use it in a workspace on Enterprise Frontier Safeguards (EFS, Anthropic's beta Zero Data Retention offering), comes with two limits. Batches aren't eligible for Zero Data Retention (ZDR): Anthropic stores a batch's prompts and responses outside the customer's bucket for up to 29 days. The customer's team also can't review batch requests, because batches have no Transcript, which is the readable copy of a prompt and response.